**Q: I keep wishing Claude Code had a little graph showing how much context I've used. Is there any way to build my own feature like that, or do I just have to hope it gets added?**

You can build it as a mod. A mod is a Claude Code plugin made of JavaScript or TypeScript event handlers, and its purpose is to add a feature of your own to Claude Code. Mods can add panes, commands, and tool call rules.

Your idea is a good match: a mod can show a pane that charts how full your context is after each request. You don't have to write the code by hand, either. Describe the pane in a Claude Code session, and Claude writes the mod.